**Review notes: a GUI test checklist for Claude Code computer use**

A teammate proposed running three checks through computer use, the Claude Code feature that lets Claude click through apps and take screenshots. In the CLI it needs macOS 14 or later, an interactive session, and a Pro, Max or Ultra plan or the Team and Enterprise public beta (v2.1.336 or later, turned on by an Owner).

**Check 1, native build**

```text
Build the MenuBarStats target, launch it, open the preferences window,
and verify the interval slider updates the label.
```

Approved. Compiling and verifying a macOS or iOS app fits in one pass: Claude runs `xcodebuild`, starts the app, works the UI and reports back.

**Check 2, layout**

```text
The settings modal clips its footer on narrow windows.
```

Please extend this. Ask Claude to shrink the app window until the bug reproduces, screenshot the clipped state and check the CSS for the modal container. Claude then resizes the window, captures the failure and reads the relevant stylesheets.

**Check 3, simulator**

```text
Open the iOS Simulator, launch the app, tap through the onboarding
screens, and tell me if any screen takes more than a second to load.
```

Approved, and no XCTest has to be written for it. Add a remark that in the Desktop app this prompt leads Claude to open the iOS Simulator pane.

**Setup line: "Toggle computer use on in Settings, on Mac or Windows."**

That describes the Desktop app, which runs on macOS and Windows. CLI users are limited to macOS and enable `computer-use` in `/mcp`. Mention also that auto-unhide, the restoring of apps hidden during full screen control, is optional in Desktop and always on in the CLI.